**Q: Does Anthropic's government cyber defense webinar cover human oversight of Claude?**

A: Yes, two of the announced topics of "Best Practices for Government: Cyber Defense and Incident Response with Claude" dealt with it. One was how analysts can check Claude's work before anyone acts, which Anthropic paired with starting investigations with more context. The other was how a team sets boundaries, described as three decisions: what Claude can see, what it can change, and what people review. Anthropic listed both under what attendees would learn in the session it scheduled for January 27, 2027.